**Q: How do I prove that Entra is sending Claude two different emails?**

Compare what SCIM provisioning sent with what single sign-on (SSO) sends. This applies to Claude Enterprise plans and Console organizations using SCIM with Microsoft Entra ID.

1. In Entra Admin Center, open Enterprise applications → [Claude SCIM app] → Provisioning → Provisioning logs. Pick a recently provisioned person and inspect Modified attributes. The value mapped to `emails[type eq "work"].value` is what SCIM gave Claude.
2. Open Enterprise applications → [Claude app] → Single sign-on → Attributes & Claims and find the email claim. For an OIDC app, look in App registrations → [Claude app] → Token configuration.

When the two source attributes point to different fields, the mismatch is confirmed.